In a release team's Slack channel, Claude gets stopped on the same routine step every week, even though the team lead has long since decided the step is fine. Claude Tag, the product that runs Claude in Slack, has a permission checker that can flag or stop actions, and **Auto mode allow rules** are the way to clear an action in advance. Each rule is a plain sentence that pre-approves an action the checker would otherwise flag or stop in a scope's sessions, where a scope is a channel, a workspace, or the whole organization.

The rule is written in the admin settings at `claude.ai/admin-settings/claude-tag` as a sentence describing that step, for the release channel's scope. Most controls there need the Owner role or, on the Enterprise plan, the **Claude Tag Admin** permission.